**Changing the scope of history search in Claude Code's fullscreen rendering**

Under fullscreen rendering, `Ctrl+R` in Claude Code brings up a search dialog in place of the inline history search. `Esc` cancels it, and either `Enter` or `Tab` puts the highlighted match into the prompt input. Ctrl+S rotates the search through three scopes: session, project and everywhere. Scope switching has no effect outside fullscreen rendering. In `~/.claude/keybindings.json`, the action for it is `historySearch:cycleScope`, in the `HistorySearch` context.